`console.url` can be filled in wrongly in two ways on a self-hosted Claude Managed Agents server. The first is adding a path after the host, as in `https://cma.example.com/alerts`. The second is using plain `http` with a host that is neither `localhost` nor a loopback address, as in `http://agents.example.com`. The setting holds the address where people open the server's console, and alert emails link to it. A value such as `https://cma.example.com` avoids both mistakes, and `http://localhost` falls under the allowed exception for `http`.